**Why tool calls get denied in a non-interactive Claude Code run**

With the `-p` flag and no permission host (an Agent SDK `canUseTool` callback or a `--permission-prompt-tool`, for example), a permission prompt has no one to receive it. Outside `dontAsk` mode, Claude Code therefore denies any call that would have prompted, unless an approval comes from elsewhere. One source of that approval is a hook that returns an allow decision on the `PermissionRequest` event.